**An unfamiliar dotfile among the memory files**

Listing a memory store directory in a self-hosted Claude Managed Agents sandbox turns up one hidden file that isn't a memory. It may look disposable, but removing it or changing its contents takes the directory out of sync: the SDK worker (`EnvironmentWorker`, Python, TypeScript or Go) skips any store directory where that file is absent or modified. Each store under `/mnt/memory/` has its own copy, to be left exactly as found. The file is the marker `.anthropic-memory-store`.